**When building a first Claude Cowork plugin, don't you need to design the subagents up front?**

No, that isn't the usual path. According to Anthropic's Claude Cowork product guide, most teams begin with a single skill, a Markdown file of instructions, written for their most repetitive task. They grow the plugin from there. A subagent, which is a purpose-built assistant running in its own context window, gets added once a job is big enough to warrant its own isolated context. A plugin can include any combination of skills, subagents, and connectors, so one skill is enough to start.